**Q: I'm writing error handling for our Claude Sonnet 5.5 integration. What error does the Messages API throw if a request carries thinking blocks produced by some unrelated account?**

None. When a request includes thinking from an account that isn't linked to yours, the API drops that thinking and carries on with the request. This applies on Claude Sonnet 5.5, Claude Haiku 5.5, Claude Fable 5.2, and Claude Mythos 5.2, where a thinking block (Claude's encrypted reasoning) is readable only by the creating account or a linked one.

The cost shows up in performance instead: the next response may take longer and consume more tokens, much like a compaction, which summarizes older turns. Accounts in the same Claude Platform parent organization, AWS organization, or Google Cloud organization count as linked.